`claude mcp list` in Claude Code tells you that an MCP server failed but not why. For a wrong path to the server file, its line reads:

```plaintext
rooms: uvx --from mcp[cli]==2.4.0 mcp run /path/to/server.py - ✘ Failed to connect — CONNECTION_CLOSED: Connection closed
```

The real error appears when you run the server's start command yourself. That is the portion of your `claude mcp add` command that follows the lone `--`:

```bash
uvx --from "mcp[cli]==2.4.0" mcp run /path/to/server.py
```

If no file exists at that path, the output is `File not found: /path/to/server.py`.